**Order of work: upgrade the computer use tool first, then change models**

A desktop agent running `computer_20251124` on Claude Opus 4.8 can be left alone, since that model is among those listed for that tool version. The same holds for `computer_20250124` on its listed models, such as Claude Haiku 4.5. Trouble starts when the model name changes to one that takes only the newer format. The tool integration must be converted beforehand, with every migration change applied together. Claude Opus 5.6 is one such model on Claude Platform, and the format it accepts is `computer_toolset_20260801`.